Marco, a civics teacher in Texas, needs the standard in his tiered lessons to match the official wording exactly. He opens the data behind a differentiated lesson to check whether the standard was shortened or reworded.

The `k12-lesson-differentiation` skill, one of the agent skills included with Claude for Teachers, adapts an existing lesson into below, at and above proficiency versions. Its social studies mapping for `differentiation.json` fixes three fields:

- `shared.subject` is set to `"Social Studies"`.
- `shared.standard_code` holds the code of the C3 or state standard.
- `shared.standard_text` holds that standard's wording.

The standard goes into these fields verbatim, never paraphrased. C3 is an inquiry design framework, and the skill defers to state standards for what students must know and be able to do. For Marco's Texas lesson, the state framework is TEKS.